**Q: Our vendor contracts don't say anything about AI. Why does the ai-governance-legal plugin treat that as a problem?**

The plugin's cold-start-interview skill, in the anthropics/claude-for-legal repository, lists missing vendor AI terms among the gaps Claude should flag after setup. Its warning is that vendor agreements may have no AI-specific provisions, and it names three consequences: vendors can train on your data, change their models without notice, and disclaim all liability for AI errors. The skill's suggested response is to review the next renewal. For the review itself, the plugin offers `/ai-governance-legal:vendor-ai-review`, which checks AI terms against your training-on-data, liability and model-change positions.